The saas-msa-review skill, which Anthropic's commercial-legal plugin in the claude-for-legal repository uses for SaaS and subscription agreements, gives Claude one auto-renewal instruction that does not depend on the review's findings. Claude must extract and record the agreement's exact renewal date and its notice window, whether or not any auto-renewal item was flagged. The reason given is that these values feed the renewal-tracker skill.